**Q: How many tools does Public Holdings expose, and is there a naming pattern?**

The Public Holdings connector for Claude, which brings a Public investment portfolio into Claude, lists 24 tools. Of these, 23 have names that start with `get_`, running alphabetically from `get_accounts` to `get_tax_lots_for_symbol`. The single exception is `check_setup`, which appears first in the list on the Claude marketplace page. So the pattern is easy to remember: one `check_` tool plus 23 `get_` tools, all written in lowercase with underscores between words, as in `get_option_chain` or `get_price_history`.